**Briefing: what the delegate handles in the Zoom Video SDK for Windows**

In the Zoom Video SDK, a delegate is the class that receives session events. The partner-built Zoom plugin in Anthropic's knowledge-work-plugins repository shows one, `MyDelegate`, in its Windows "Session Join Pattern" example.

**The obligation.** A class that implements `IZoomVideoSDKDelegate` must implement every pure virtual method. Callbacks the program has no use for get empty bodies. Among them are `onSessionNeedPassword`, `onUserShareStatusChanged`, `onCommandReceived`, `onCloudRecordingStatus` and the overload `onSessionLeave(ZoomVideoSDKSessionLeaveReason reason)`.

**Session start.** `onSessionJoin()` is where media begins. The join request sets `context.audioOption.connect = false`, `context.audioOption.mute = true` and `context.videoOption.localVideoOn = false` on its session context. The callback then calls `getAudioHelper()->startAudio()` and `getVideoHelper()->startVideo()`.

**User events.** `onUserJoin`, `onUserLeave`, `onUserVideoStatusChanged` and `onUserAudioStatusChanged` each receive a list of type `IVideoSDKVector<IZoomVideoSDKUser*>*`. The list is walked with `GetCount()` and `GetItem(i)`:

```cpp
void onUserVideoStatusChanged(IZoomVideoSDKVideoHelper* helper,
                              IVideoSDKVector<IZoomVideoSDKUser*>* userList) override {
    for (int i = 0; i < userList->GetCount(); i++) {
        IZoomVideoSDKUser* user = userList->GetItem(i);
        bool isOn = user->GetVideoPipe()->getVideoStatus().isOn;
    }
}
```

The audio counterpart reads mute state with `user->getAudioStatus().isMuted`.

**Chat.** Incoming messages reach `onChatNewMessageNotify`, which gets an `IZoomVideoSDKChatMessage* msg`. The sender's name comes from `msg->getSendUser()->getUserName()` and the text from `msg->getContent()`.

**Errors.** `onError(ZoomVideoSDKErrors errorCode, int detailErrorCode)` delivers two values, an error code and a detail code. The example prints both.